**Don't reuse a Claude Tag channel block for a different channel**

When a team moves to a new Slack channel, swapping the channel ID in the existing Terraform block can look like a small edit. For Claude Tag it is destructive whenever deletion protection is off: the original channel is removed, and its sessions and memory are deleted permanently. Claude Enterprise organizations that use the beta Claude Tag API through Anthropic's provider should keep the resource pointed at its original channel. The attribute to leave unchanged is `slack` on `anthropic_beta_claude_tag_slack_channel`.